A call to an internal MCP (Model Context Protocol) tool travels in three steps when that tool is wrapped as a custom tool in a Claude Managed Agents (beta) self-hosted sandbox. The agent announces the call, your sandbox worker passes it to the server on your network through an MCP session it already has open, and the worker sends the server's answer back. Forwarding happens only for allowed calls. No special mechanism is involved, since ordinary custom tools use the same two events: `agent.custom_tool_use` for the request and `user.custom_tool_result` for the answer.